Gap-surfacer, the gap-tracking skill in the regulatory-legal plugin of Anthropic's claude-for-legal repository, includes a pointer for non-lawyers who need to find a lawyer before certifying compliance or closing a gap. It calls the professional regulator's referral service "the fastest starting point." The bodies it names are the state bar in the US, the SRA or Bar Standards Board in England & Wales, and the Law Society in Scotland, Northern Ireland, Ireland, Canada or Australia. Users elsewhere are directed to their jurisdiction's equivalent.